# Design Note: Displaying Answers from Claude's Web Search Tool

**Goal.** Our answer screen shows responses produced with Claude's built-in web search tool (type `web_search_20250305`). Readers should be able to verify Claude's sources and see how it arrived at its conclusions. The block names in this note follow the Python material in the Claude Academy course "Claude with Google Cloud's Vertex AI".

**Approach.** The tool's response structure is designed for rich UI rendering, so we adopt the typical four-part presentation.

1. *Reference list at the top.* The data comes from the `WebSearchToolResultBlock`, which contains the search results. Every `WebSearchResultBlock` is one result with a title and a URL, and that pair makes one row of the list.
2. *Body.* Text blocks appear as regular content.
3. *Inline citations.* `CitationsWebSearchResultLocation` supplies the specific text citations that support Claude's statements. We render each citation inline, with a link back to the material it came from.
4. *Highlights.* Cited text is highlighted so a reader can see how Claude supports what it says.

**Why both a list and inline citations.** The two elements answer different questions. The reference list tells a reader which pages the search returned. An inline citation tells a reader which text supports a given statement.

**Rejected option.** We considered showing only the text blocks. That layout hides the evidence behind Claude's responses, and visible evidence is what lets the citation system build trust with users.